Two divisions of a manufacturer share a planning channel between their workspaces in a Slack Enterprise Grid. An admin gave the channel its own instructions, and a developer confirmed them with a read, yet Claude seems to ignore them. The read uses the Claude Tag API (beta, Claude Enterprise only) from Python:

```python
client = anthropic.Anthropic()

channel = client.beta.organization.claude_tag.slack_channels.retrieve(
    "slch_011CZkZmRt4vNq8sHbYw2KdX",
    include_inherited=True,
)

print(channel.settings.instructions)
```

This call normally shows the settings that apply after combining channel, workspace and Slack defaults, the organization-wide values set in claude.ai. Channels shared across Grid workspaces are an exception: Claude might use only the Slack defaults there, whatever the API returns. The developer should compare the observed behavior with the defaults in claude.ai and mark shared channels as uncertain in any report.